Discernment, in the Description-Discernment loop taught by Claude Academy's "AI Fluency for K-12 Educators" course, means judging what the model returned and feeding that judgment forward. The teacher looks at three things in the response: its quality, its relevance and its bias. What the teacher concludes then goes into the next prompt, which becomes sharper as a result. Discernment pairs with Description, the skill of communicating a vision so the model can act on it.